Normalized coordinates, Claude API pixel positions converted to the [0, 1] range by dividing by the resized image's dimensions, can be placed on any surface you act on. Multiply them by that surface's width and height, whether it is the original image, a full-resolution scan, or a screen. One extra step applies on HiDPI displays, where screenshot pixels differ from logical coordinates: also divide by the display scale factor.

```python
# Python
px, py = rel_x * target_width, rel_y * target_height
# HiDPI screens only:
px, py = px / scale_factor, py / scale_factor
```